`max_tokens` on an on-demand compaction request is a ceiling for the entire summarization call. On-demand compaction is a Claude API beta (header `compact-2026-09-04`) in which a request with `"compaction": {"type": "summarize"}` returns a summary block in place of a reply. Any thinking that happens before the summary counts against the same `max_tokens` value. If the call reaches the limit, no summary comes back. The parameter is spelled `maxTokens` in the Java and PHP SDKs and `MaxTokens` in the C# and Go SDKs.